The Claude Enterprise Analytics API reports Claude Code activity for Claude Enterprise organizations. It covers usage by people who sign in to Claude Code with their Enterprise subscription, which is attributed to their claude.ai organization and is therefore omitted by the separate Claude Code Analytics API. It isn't available on other plans. The two APIs also differ in credentials: the Claude Enterprise Analytics API uses an Analytics API key instead of an Admin API key.